**Freeing the machine for another job**

Rendering tonight's trailer needs every bit of the workstation, but a film-festival developer still has a subtitle-checking agent running there on self-hosted Claude Managed Agents. The setup is the development Docker Compose stack: a server, a PostgreSQL database and workers that run each session in its own sandbox container. Her plan was to kill containers one by one, and she wasn't sure what that would do to her test sessions.

One command stops the stack. She runs it in the terminal that she uses for `docker compose`, not the one where `ant` points at the local server:

```bash
docker compose down --remove-orphans
```

The containers are deleted. The database stays, and so do the volumes that hold the sessions' files. Erasing agents, sessions and files is a separate step that uses different commands.